An engineer at an insurer needs reviewers to verify that her plan for a claim status panel covers the specification. Claude Academy's AI-native SDLC playbook shows a `plan.md`, the committed plan from Claude Code plan mode, with four sections:

```markdown
## Files that change

portal/src/claims/StatusPanel.tsx (new), claims-api/routes/status.py, claims-api/tests/test_status.py

## Order of work

1. Add the status endpoint behind existing auth (R1, R2, R3).
2. Panel against the endpoint, with the 60-second cache (R1, R4).
3. Wire into the portal nav.

## Risks

The claims-core API rate-limits at 50 rps; the panel must cache (spec concern 3).

## Proof

test_status.py covers the four claim states (R2) and fails on any extra field (R3); screenshot matches the approved mock.
```

R1 to R4 are the numbered requirements in `spec.md`, the specification, and concern 3 is a risk that `spec.md` flagged. Because the plan cites them, her reviewers can check it against the spec line by line.